**Q: Indexing 300 repositories with a Managed Agents workflow. I'd take 299 results and a note about the missing one over a dead run. How do I say that?**

State it in the agent's `system` prompt, because in Claude Managed Agents (beta) the agent writes the dynamic workflow from that prompt. For a contract-review agent the line reads:

```text
One agent failing must not fail the run. List a contract whose agent failed as not covered.
```

Reword it for your domain:

```text
One agent failing must not fail the run. List a repository whose agent failed as not covered.
```

The first sentence asks for a workflow that carries on after a single agent's failure. The second makes the gap visible in the results, so you know which repository went unprocessed.